**Q: Email, or name plus company: which finds a person best in Common Room's contact-research skill?**

Email. The skill queries the Contact object with `commonroom_list_objects`, and it marks the email filter as the most reliable. The filter depends on what you supply:

- **Email address:** `memberEmail` `eq` the full address.
- **Name and company:** `fullName` `like` the name, together with `companyWebsite` `eq` the company's domain. If several contacts match, Claude is told to show the matches.
- **Name only:** `fullName` `like` the name. If several match, Claude shows a brief list and asks which person you mean.

Note that the company filter compares against the domain, not the company's name.